In a spreadsheet at a commercial laundry service, one column tracks when each integration token was last replaced. The newest row belongs to an agent that files machine-fault notices through an OAuth-protected MCP server, using a token tied to the operations manager's login.

Workload authorization grants (WAG) remove that row. They are part of agent identity in Claude Managed Agents: the agent reaches the MCP server under its own identity instead of the manager's, and there is no token or secret to create, store, or rotate. The mechanism is based on the Workload Authorization Grant draft specification, draft-carleton-workload-authz-grant.

The feature is in beta and available only by request, so the laundry service first asks for access for its organization at https://claude.com/form/workload-authorization-grants. It also needs to confirm that the MCP server supports WAG.